**Q: Exact thresholds for "quiet" vs. "gone" in the Small Business plugin's review-reputation skill?**

Anthropic's churn-signals.md reference file for that skill applies this rule to any customer with three or more orders or jobs:

```
their normal interval = median gap between their own orders
quiet                 = current gap > 2× their normal interval
gone                  = current gap > 3× their normal interval
```

The baseline is the median of that customer's own gaps, and the current gap is compared with it. In the file's examples, Dana R. has a 3-month normal interval and a 7-month current gap, which passes 2× but not 3×, so she is quiet. M. Alvarez has a 6-week interval and a 5-month gap, which passes 3×, so that customer is gone and a candidate for a win-back, meaning a message meant to bring them back.